How does Go code step through a Claude stream and make sure it gets closed? With the Claude API Go SDK, closing is scheduled first, immediately after the stream comes back from `client.Messages.NewStreaming`. The events are then taken singly: the loop condition is `stream.Next()`, the event for each pass comes from `stream.Current()`, and the cleanup line placed above the loop is `defer stream.Close()`. This example counts the events.

```go
stream := client.Messages.NewStreaming(ctx, params)
defer stream.Close()

count := 0
for stream.Next() {
    _ = stream.Current()
    count++
}
if err := stream.Err(); err != nil {
    log.Fatal(err)
}
fmt.Println(count)
```